**A side panel preference that other hosts may ignore**

An MCP App that runs in hosts besides Claude can't count on them to honor a server's request to open the app's UI in the side panel automatically. Neither the MCP Apps specification nor the types in the MCP Apps SDK include the setting for that request, and its location may move in the future. The setting in question is `preferredDisplayMode`, an extension that is currently declared in `_meta.ui` of the `ui://` resource.